**Finding one version that suits two plugins**

A `2.x` release at or above `2.1.0` satisfies both a plugin that asks for `^2.0` of a dependency and another that asks for `>=2.1`. The first range keeps the version within `2.x`, and the second sets the floor at `2.1`. Claude Code combines ranges in this way whenever multiple installed plugins constrain one shared dependency and it is installing or updating that dependency from git tags. Among the tags that fit all the ranges together, the lookup selects the highest.